Omar reaches the screen for handing out seats in his agency's new Claude for Government deployment and reads that there are none to distribute. He assumes setup is stuck and starts drafting a note to his manager about a delay.

He can keep going. When the Seats and spend caps step of the tenant setup wizard reports no seats to distribute, the administrator should continue to the next step.

The message does create a follow-up task. In this situation, members of an organization can't use Claude until that organization has a seat tier of its own; a seat tier sets each person's spend limits. If Omar's tenant has a legal organization and a finance organization, each one needs its own tier. He should make sure those exist before telling either team that Claude is ready.